**`BetaUserProfile`**

`BetaUserProfile` is the Claude API object that represents a user profile, and in JSON it carries `"type": "user_profile"`. It belongs to the beta API. The object is a record of an entity that a platform serves through the API. That entity may be an end-user of the platform's own product, or it may be a company to which the platform resells Claude access. The Update User Profile endpoint, `POST /v1/user_profiles/{user_profile_id}`, returns an object of this kind.